Starting to link a cloud account without finishing verification leaves the account unlinked, and only your own browser has a record of the attempt. Other admins who look in the Verification Portal for Claude Platform will see the account as not linked until verification succeeds. To resume, go to **Linked accounts**, open the account and click **Continue verification**. The status that calls for this step is **Waiting for verification**.